**Q: My colleague never got the invite email for my Claude artifact. I assume that's because she doesn't have a Claude account yet?**

That isn't the cause. People don't need a Claude account to receive an artifact invitation email. When an invitation doesn't arrive, there are three possible reasons: she may have unsubscribed, an earlier email to her address may have bounced, or a daily sending limit may have been reached. The account matters at the next step, because she needs a Claude account to accept the invitation and open the artifact. She can use an existing account even if it has a different email address. Email invitations are in beta on Pro, Max, Ultra, Team, and Enterprise plans.